Diego is about to spend his afternoon writing an app that saves his nonprofit's Zoom volunteer trainings. He would rather check the setup first than discover halfway through that something is missing on the account.

The Zoom plugin's Recording & Transcription guide, in the partner-built Claude plugin within Anthropic's knowledge-work-plugins repository, lists three prerequisites:

- Cloud recording must be enabled on the Zoom account.
- The app needs the `recording:read` scope.
- The app needs a webhook endpoint for the `recording.completed` event.

Each one maps to a stage of the guide's flow. Cloud recording produces the files, the `recording.completed` webhook reaches the endpoint once the recording has processed, and the app then downloads the files through the API. Diego confirms the account setting, adds `recording:read` to his app, and sets up an endpoint before writing the download logic.